A community theater's box-office site is written in PHP, with a front end whose dependencies are managed by pnpm and a Python mailing script locked with Poetry. The volunteer who maintains it drafted a bootstrap file that downloads each dependency tool before an agent can start on bug fixes.

With Claude Managed Agents (beta), a `cloud` environment already has all three tools in its Anthropic-managed Linux container. The pre-installed package managers for these languages are:

- **Python:** pip, uv and Poetry
- **Node.js:** npm, Yarn, pnpm and Bun
- **Ruby:** Bundler and RubyGems
- **PHP 8.3:** Composer

The volunteer can discard the bootstrap file and instruct the agent to use Composer for the site, pnpm for the front end and Poetry for the script. A self-hosted sandbox is different: it runs on your infrastructure with whatever your worker provides.